**Old input, new home: a comparison for Claude Code Action v0.x and v1.0**

Claude Code Action v1.0 deprecates a set of v0.x inputs. Their replacements sit in the `prompt` input, in the `claude_args` input (which passes Claude Code CLI flags), in the `settings` input, or in the GitHub Actions job.

| v0.x input | v1.0 location | Form |
| --- | --- | --- |
| `direct_prompt` | `prompt` | direct drop-in replacement |
| `override_prompt` | `prompt` | use GitHub context variables instead |
| `custom_instructions` | `claude_args` | `--append-system-prompt` |
| `max_turns` | `claude_args` | `--max-turns` |
| `model` | `claude_args` | `--model` |
| `allowed_tools` | `claude_args` | `--allowedTools` |
| `disallowed_tools` | `claude_args` | `--disallowedTools` |
| `mcp_config` | `claude_args` | `--mcp-config` |
| `claude_env` | `settings` | JSON with an `env` object |
| `timeout_minutes` | the job | `timeout-minutes` |

The flag spellings follow two patterns. `--max-turns` and `--mcp-config` are hyphenated, while `--allowedTools` and `--disallowedTools` use camel case.

For `custom_instructions`, the choice of flag decides what happens to the default prompt. With `--append-system-prompt`, the text is appended to the default, which is how v0 worked. With `--system-prompt`, the default prompt is replaced entirely.

Environment variables do not go into `claude_args`. What `claude_env` held in v0.x is now written as JSON under `settings`:

```yaml
- uses: anthropics/claude-code-action@v1
  with:
    settings: |
      {
        "env": {
          "NODE_ENV": "test",
          "CI": "true"
        }
      }
```

The timeout leaves the action's inputs altogether. GitHub Actions' own `timeout-minutes` takes the place of `timeout_minutes`, and it is configured at the job level rather than at the input level.